**Is there a cap on how many rounds of web search Claude runs inside one API call?**

Yes. Server tools, such as web search, run in a sampling loop on the API's side, and that loop has an iteration limit. The default is 10 iterations for each request. When the loop reaches the limit, the Claude Messages API returns a successful response whose `stop_reason` field is `"pause_turn"`. That value is not an error: the turn is paused rather than complete. To let Claude finish, send the response's assistant content back in a new request with the same `tools`. If the request enables Resumable Messages, which are in beta, the paused turn continues with its resumption token instead.